Reasons for each edit, warnings about prompts, and a closing to-do list accompany an automated move to a newer Claude model. The warnings cover subagent, instruction-following, tool-triggering and length-control prompts, any of which might act differently on the target model. The list is for you to work through, and it usually names new rate limit and cost baselines, integration tests and length-controlling prompts. All of this output comes from `/claude-api migrate` in the `claude-api` Agent Skill.